Which seat tier does a newcomer to a Claude for Government organization receive? A directory group mapping takes priority: if one of the person's groups is mapped to a tier, that tier applies. Without such a mapping, the tier marked **New members start here** on the Tiers page is used. When neither applies, the choice is the tier that has a **Limit**, a free seat, and the lowest **Sort order**. This sequence is how seats are assigned automatically. A full mapped or marked tier leaves the newcomer without a seat instead of moving them to another tier.